Friendly framing seemed harmless in a pet adoption matcher: before each finished background check on shelter availability, the app inserts a line such as "Here is an update." On threaded conversations, those requests now fail with a complaint about an unexpected ID.

Order is the cause. On a message thread in the Claude Messages API, async tool results travel on a continue request (any request after the one that created the thread) like other new messages. That covers running results, for calls still in progress, and late results, sent after a call's first answer. A late result has a fixed position: the first message of the request, ahead of any text in that message. Anywhere else in `messages`, it can cause a 404 error or the `unexpected tool_use_id` error. Moving the `tool_result` block above the update line puts it where it belongs.